**Q: We're opening several new sites, and I'm dreading setting up all the groups and adding staff by hand in Oneteam. How much of that can Claude take over through the Oneteam connector?**

Oneteam's connector for Claude covers both the structure and the invitations. Claude can list your organisations and show how they are structured into communities, teams and function groups. It can create communities, teams and function groups in bulk, which suits setting up many at once. For people, it can invite new members by email and assign them to communities and function groups. The connector's tools for this area include `list_my_organisations`, `get_organisation_structure`, `create_organisation_structure` and `invite_user`. Each tool in the Oneteam connector operates on one organisation that you belong to.